Implicit precision handling and undocumented business rules are among the complexities worth discovering before a production migration. They surface during a phase built around a proof of concept: one critical subroutine or calculation routine is modernized and run side by side with the original to show identical outputs. In the same phase, the agentic coding tool Claude Code is deployed to analyze the legacy code, and the work includes extracting business logic, documenting hidden dependencies, producing first translations to Java or Python, drawing data flow diagrams and spotting technical debt patterns. This is weeks 3-4 of the example timeline in Anthropic's Code Modernization Playbook.